The `supported` flag under `capabilities.thinking.types` in Claude Platform's Models API says whether a given Claude model accepts a given `thinking.type` value. Two values matter for turning off thinking on the Messages API, `"disabled"` and `"between_tools"`, and each has its own entry with its own flag. A model takes one of them or neither. The flag is meant to be read before the request goes out, because a Messages API call carrying a value marked `false` for that model is answered with a 400 error.